**Claude Tag federated agent access: a gateway that rejects every token**

Federated agent access lets Claude Tag call a gateway you connect, presenting an identity token. When that gateway answers every request with 401 or 403, including the connection check's token for the **Control subject** (a reserved agent), one standard check holds a wrong value. The candidates are audience, issuer, signing keys, time, and subject. Read the gateway's log of the failing check first, since it is the fastest route. If nothing is logged, compare each check against the values shown in the **Connect a gateway** dialog before you enter an address.